**Interrupted and out of budget at the same time**

Getting work moving again takes two actions when a Claude Managed Agents (beta) session was interrupted and also hit its budget. Raise the budget or remove it first, because messages are refused with 400 before that. This step alone restarts only the workflow runs (executions of agent-written workflows) whose sole reason for pausing was the budget. Second, send a `user.message` telling the agent to continue, which covers the runs that the interrupt paused as well. The state in which this order matters is `idle` with the stop reason `budget_reached`.